**Does `budget_tokens` limit the length of the thinking summary I get back from Claude Haiku 4.5? And how does it relate to `max_tokens`?**

It applies to the full thinking, not to the summary that the response returns. The field belongs to manual extended thinking, `thinking: {"type": "enabled", "budget_tokens": N}`, which is the Claude API's legacy thinking mechanism and the only one that Claude Haiku 4.5 supports. Treat the number as a target for how many tokens Claude uses for thinking, because it isn't a strict cap.

As for `max_tokens`, the budget must be the smaller of the two, which leaves room for the response. The exception is a request that uses interleaved thinking. None of this carries over to Claude 4.7 and later models, which return a 400 error for manual extended thinking.